To read a list of Anthropic Workspaces into a Terraform configuration, use the `anthropic_beta_workspaces` data source. It belongs to the public beta Anthropic Terraform provider, which a configuration selects with this line:

```hcl
source = "anthropics/anthropic"
```

Results arrive in the read-only `items` list. Every argument can be left out: `ids` and `user_profile_ids` filter the Workspaces, `include_archived` and `include_default` decide whether archived Workspaces and the default Workspace appear, `max_items` caps the number fetched, and `betas` adds `anthropic-beta` header values.